# Incident Write-Up: A Claude API Operations Agent That Waited on Its Tools

**What users saw.** An on-call assistant built on the Claude API answered slowly, and traces showed most of the time passing between model calls.

**Finding 1: the tools ran in a queue.** Responses contained several independent tool calls, which is called parallel tool use, but our loop executed them one at a time and saved nothing. We now run independent calls concurrently, and we confirmed that no code path disables parallel calls. The restart and rollback tools stay sequential, because they have side effects and their order matters.

**Finding 2: results were scattered.** The loop sent one message per tool result and opened each with a comment. All results from a response now go back in a single user message, ahead of any text.

**Finding 3: log searches started late.** We waited for the whole streamed response before running anything. Checking the stop reason first is the normal rule, and we keep it for tools that write. Log search is independent and read-only, so it now starts when its own `content_block_stop` event arrives. The loop validates the parsed input against the tool's schema beforehand, and drops the result if the response ends with a stop reason other than `tool_use`.

**Finding 4: one tool was slow in itself.** Service-ownership lookups repeated often, so we cache their results, and every tool now has a timeout. Work the answer does not depend on moved off the critical path. For our slow custom diagnostics tool we are testing async tools: the application answers the call right away, and Claude continues working while the tool runs.